The error text `Schema is too complex for compilation.` can come back from a structured outputs request on Claude Mythos Preview or a model at version 5.5 or lower. The recommended response, which also suits a request that has reached the limit of 24 optional parameters, is to move parameters into `required` wherever possible. The API compiles a schema into a grammar, and each optional parameter roughly doubles a portion of that grammar's state space. When a parameter always has a reasonable default, consider requiring it and having Claude write the default value explicitly.